`modelUsage` is a field on the Claude Agent SDK result message in TypeScript; Python calls it `ResultMessage.model_usage`. It maps each model name to that model's token counts and cost. The map is useful when an agent runs several models, for example Opus as the main agent and Haiku for subagents, because it shows where the tokens are going. Subagent requests are included alongside the top-level loop. The cost figures are client-side estimates rather than authoritative billing data.